The Okta mapping is corrected and the full sync is finished, but new hires at Marcus's accounting firm now get an out-of-seats error when logging in to Claude.

Ghost accounts are a likely cause. After an Okta SSO/SCIM email mismatch, where SCIM provisioning and single sign-on sent different emails, the accounts originally provisioned with the incorrect email may still exist in the Claude organization. They occupy seats that can never be used. If ghost accounts occupy all contracted seats, new logins fail with an out-of-seats error even after the mapping is fixed. The scenario applies to Enterprise plans and Console organizations using SCIM provisioning.

Marcus should contact Claude's Support team to deprovision the ghost accounts, sending his organization's domain, the affected person's email, and attribute mapping screenshots. Once they are removed, people with the corrected email may need to be re-invited or re-provisioned.